Porting a Google Cloud service from one language to another means renaming the setting that lets the Anthropic SDK trade identity tokens for Claude API access tokens and keep them refreshed under Workload Identity Federation. The names are:

- Python: `identity_token_provider`
- TypeScript: `identityTokenProvider`
- PHP: `identityProvider`
- C#: `IdentityTokenProvider`
- Go: `option.WithFederationTokenProvider()`
- Java: `IdentityTokenConfig`
- Rust: `.identity_token()`

Note that the PHP name has no `Token` in it, and that the TypeScript and C# names differ only in their first letter's case.